An educator who wants to leave AI training with written ethical commitments, an AI value document rooted in personal values, and experience on a real piece of their own work can get all three from one Claude Academy course. Its closing part brings Delegation, Description, Discernment and Diligence together in a full end-to-end 4D workflow. The course is "AI Fluency for pK–12 educators."